Anthropic's list of well-known public module hosts decides how Go's `proxy.golang.org` and `sum.golang.org` treat a module requested from a `limited` Claude Managed Agents (beta) sandbox. Most modules from listed hosts, such as `github.com`, `golang.org` and `k8s.io`, are served in full. `allowed_hosts` has no effect on this list. Any other module, even a dependency, gets only versions that the proxy has cached, plus a 404 from `sum.golang.org`, so Go cannot add it to `go.sum`. A version recorded in `go.sum` already needs no checksum lookup.